**Document mentions built on MCP resources**

A document mention feature lets users type `@document_name` to reference a file. It can be built with two resources, the Model Context Protocol (MCP) feature through which a server exposes data. The first resource lists all available documents, which the application shows for autocomplete when the user types `@`. The second fetches the contents of one specific document. When the user submits a message that contains a mention, the application automatically injects those contents into the prompt sent to Claude.